An enterprise agent can reach its go/no-go decision and still get stuck. Sometimes the decision is split among several stakeholders and no one is able to make the call. Sometimes operations lag behind: nobody has been named owner, no rollback trigger exists, no team has been trained, and in regulated settings governance documents may not describe the new process. Anthropic's forward deployed engineers report these as the two failure modes that remain common in Phase 4 (Go live) of their idea-to-production playbook, which Abby Sticha described in the December 7, 2026 article "How Anthropic's engineers turn ideas into AI agents."